A volunteer-scheduling tool for a food bank runs on Claude Sonnet 4.6. For tricky rosters, the developer makes two calls: one asking the model to write out its reasoning about shift conflicts, and a second asking for the final schedule.

Claude Sonnet 4.6, a previous-generation Sonnet, supports adaptive thinking, and that is the recommended thinking mode for it. Thinking is reasoning the model does before its answer, so a single request with `thinking: {type: "adaptive"}` can replace the two-call arrangement.

Support can be confirmed through the Models API. This Python SDK snippet lists the models that offer adaptive thinking, guarding against `capabilities` being `None`:

```python
[m.id for m in client.models.list()
 if m.capabilities
 and m.capabilities.thinking.types.adaptive.supported]
```

For new work, the current Sonnet is Claude Sonnet 5.6 (`claude-sonnet-5-6`).